**Where to find out who must be eligible**

Your Anthropic account team is the place to learn how the eligibility check works when you offer customers zero data retention (ZDR, on certain models) through a product that restricts what Claude is asked or what it returns. When the same product provides Enterprise Frontier Safeguards (EFS) on a cloud platform, Claude Platform on AWS among them, the starting point is instead the requirements set for each kind of offering. Both directions concern non-promptable offerings, the name for products with such reliable limits.